A bouquet-recommendation service for florists validates its provisioning records strictly, and it rejects any record with an empty encryption-key column. One wholesale florist brought a storage bucket and no key, so its setup is stuck.

The validation is too strict. When the Admin API creates a customer-linked Enterprise Frontier Safeguards (EFS) workspace on Claude Platform, `external_key_id` is the conditional field: it holds the customer's key only if the platform registered one. For this florist, the request sets `user_profile_id`, `safeguards_storage`, and `transcripts_storage`, and has no key to supply.

For florists that did send a key, the field needs care. Attaching a key is permanent. Anthropic's record of the key can't be deleted, even after the workspace is archived and the user profile is deleted. Anthropic also doesn't check who owns a key, so the developer confirms that it belongs to the customer before registering it.